**Tenant restrictions, Claude for Government: what device, what header?**

The device is your agency's network appliance, meaning a forward proxy, a secure web gateway, or similar equipment able to inspect and modify HTTPS traffic. The header is `Anthropic-Allowed-Tenant-Ids`, and its value is the list of tenant IDs you allow, separated by commas. The appliance injects it on every request it forwards to Claude for Government, after removing any copy that the client sent. An allowlist with one tenant looks like this:

```text
Anthropic-Allowed-Tenant-Ids: umb_00000000-0000-4000-8000-000000000000
```

Requests that authenticate as a tenant outside the list are refused.